**Q: For the color on the Fable launch video, I gather Shihipar just had Claude generate some options and chose his favorite. Did that work?**

A: That was his first attempt, and he changed course. Anthropic's Thariq Shihipar writes in his July 6, 2026 field guide to Claude Fable 5 that the video looked a bit muted. He knew this came down to color grading but didn't really know what color grading was. He first tried getting Claude to produce a few variations to pick from, then realized he didn't know what "good" looked like in color grading. Instead, he asked Claude to teach him about the subject so that he could discover his unknowns, the gaps in what he knew.